The Claude Managed Agents service (beta) keeps the event history of a session, the running agent instance that performs a task. Events are the messages passed between the application and the agent, such as user turns, tool results and status updates. Beyond streaming responses through server-sent events (SSE), a developer can fetch that stored history in full from the service.